Ingrid's company runs its main product on AWS, where engineers sign in through single sign-on, and a European subsidiary reaches Claude through Vertex. She maintains one Ruby library for both and has to choose a minimum version of the Anthropic Ruby SDK for it.

Three releases determine the answer. Version 1.33.0 (2026-04-10) added the Vertex EU region, which serves the subsidiary. Version 1.39.0 (2026-05-06) added AWS SSO config resolution to the client, which matches how the engineers sign in. Version 1.40.0 (2026-05-11) added an AWS client for Claude Platform on AWS.

The newest of the three sets the floor, so Ingrid should require 1.40.0 or later. The AWS client is a separate addition from the Bedrock Mantle client, which the SDK introduced in version 1.30.0 (2026-04-07).